Generate-then-revise chaining is a two-request pattern in which Claude first produces a response and is then asked to improve it. The pattern works because the follow-up prompt gives Claude a clear, focused improvement task and lets it attend to one specific aspect at a time. It helps even when the initial response did not satisfy all the requirements, since the second request is there to address what the first one missed.